**No data in the bucket and no error in the Console**

An empty Google Cloud Storage bucket alongside a Claude Console that reports nothing wrong is what an organization sees after it goes over one of Anthropic's caps. Because nothing signals the problem, the time to prevent it is before linking the bucket: speak with the Anthropic account team if the plan involves a second bucket or a large number of workspaces. The caps apply to how many buckets and how many workspaces take part in customer-owned storage, the Enterprise Frontier Safeguards beta feature that keeps Sealed Safety Data in your own cloud account.